Claude Code 2.1.326 tightened how shell commands are handled in three ways. Code Mode's `$` shell helper now refuses some values with an error, and nothing runs when it does. Auto mode now stops some shell commands that ran before. On macOS, some Bash commands that ran before now ask first or are refused.